# Briefing for new team members: answering Claude's tool calls

Welcome to the agent team. Our backend uses the Claude Messages API with async tools, which let a slow custom tool report that it is still working and deliver its outcome later. They need a model that supports them, and batch processing doesn't support them. Three habits cover most of your first week.

**Answer everything, immediately, first.** When a Claude response contains calls, the very next message has to begin with a `tool_result` for each one. A call to the wait tool is a call like the others and needs its answer. Skip one, or put a sentence of text above the results, and the request returns `` `tool_use` ids were found without `tool_result` blocks immediately after ``.

**Declare unfinished work in the field, not in prose.** These two first results look alike and behave differently:

```python
final = {"type": "tool_result", "tool_use_id": call_id,
         "content": [{"type": "text", "text": "Crawl started."}]}

running = {"type": "tool_result", "tool_use_id": call_id, "status": "running",
           "content": [{"type": "text", "text": "Crawl started."}]}
```

The first has no `status`, so the API treats it as final despite its wording, and the call accepts nothing more. Only the second leaves the call open for further results.

**Map our job states to the three allowed values.** Our queue reports states such as `queued` and `error`. The API accepts only `"running"`, `"completed"` and `"failed"` in `status`, and rejects anything else with `Input should be 'running', 'completed' or 'failed'`. Translate the state before you build the block.